**How do I sanity-check a printed workflow?**

*My Claude Managed Agents agent printed the dynamic workflow from its last run. I figured the platform fetched the stored version for it. A teammate says I should verify it anyway. Against what?*

Your teammate is right, because nothing was fetched. In Managed Agents (beta), the agent writes the workflow out again from its own context. What you are holding is the agent's copy, not a record, and it should be described that way when you share it.

Check the phase names in the printout against the `workflow_run.created` event for that same run. The event cuts names to 64 characters, so a longer name appears there in shortened form. If the names don't match, treat the workflow as not obtained and work from the run's events and threads.